**I can see `TLS certificate reloaded` in my proxy logs. Does that mean my Docker Compose MCP tunnel is on the new certificate?**

Only if the line's time is after setup ran. When a Claude Enterprise install switches to a certificate authority (CA) that setup added, and the `openssl verify` check has printed `OK`, rerun this from the deployment directory:

```bash
docker compose logs --since 1h mcp-proxy
```

The output covers the past hour, so compare the time on the line with when you ran setup. Keep rerunning the command until a later `TLS certificate reloaded` appears. If it's still missing after 2 minutes, stop waiting and create the proxy and tunnel client containers again instead. On a research preview tunnel, these steps need release 3.0.0 or later.